`usage_tier` is a spend limit scope type in the Claude API, one of the scope types defined for List Effective Spend Limits (an endpoint for Claude Enterprise organizations only). It denotes the monthly spend cap Anthropic sets for a Claude Console organization from its usage tier, or a higher cap Anthropic granted. The scope is read-only. Its `created_at` and `updated_at` are the organization's creation time, so `amount` can change with no change to `updated_at`.